**What does the top level of the JSON look like when I list memory stores on Amazon Bedrock, and how do I know I've reached the last page?**

The response from the Claude API's beta List Memory Stores (Amazon Bedrock) endpoint, `GET /anthropic/v1/memory_stores`, has two top-level fields.

- `data` is an array of `BetaManagedAgentsBedrockMemoryStoreListItem` objects, which are the memory stores on the current page, newest first.
- `next_page` is a string or `null`. As a string, it is an opaque cursor that starts with `page_` and matches `^page_[A-Za-z0-9_-]+$`.

A `null` value in `next_page` means there are no more results. Otherwise, pass the cursor as the `page` query parameter of your next request, along with any filters you used.